The server errors category in Claude Code also takes in messages about a response that was interrupted partway. Examples are `Server error mid-response. The response above may be incomplete.`, `Connection lost mid-response`, `Your computer went to sleep mid-response` and `Response stalled mid-stream`. Two more in the same group are `Part of the response never arrived` and `The response stream was malformed`.